Owen's clients keep most of their money at one institution and some at another. During prep he is asked which system should supply balances, and he hopes to be told the right answer. The `/pre-meeting` skill in Anthropic's Claude for Financial Advisors plugin leaves that choice to him. When Claude asks whether the custodian or the portfolio platform is the book of record, the skill tells it to say what each option gives and to recommend neither. One point matters for Owen: a custodian's figures cover only the accounts it holds, so a household with accounts elsewhere gets partial totals from it. The read for custodian-only data waits for his answer too, and it then goes out in the same parallel pull as the read for the figures both systems share.